To have Claude process supplied data into a fixed layout, open the prompt by saying who Claude is acting as and what the job is. Wrap the input in tags such as `<data>{{DATA}}</data>`, substituting the real content for the placeholder. Next write "Output following this example format:" and give a sample structure. Finish by listing the items, as in "Now, analyze AcmeGiant and AcmeDataCo using this format." This sequence is a prompt pattern for constraining Claude with examples.